Claude Meetings, the beta feature that lets Claude join Google Meet calls, has different defaults depending on the plan. On Claude Team plans, both the feature itself and joining calls with outside guests are on by default, and an Owner can switch off either one. On Enterprise plans, an Owner turns each of the two on. Anthropic described these settings in its November 12, 2026 announcement.